Looking at a trace dashboard, site reliability engineer Hannah wants the work done by her test scripts to appear nested beneath the Claude Code activity that launched them, so she can follow one run from top to bottom.

The changelog for Claude Code 2.1.97 and 2.1.98 describes the mechanism. When OTEL (OpenTelemetry) tracing is enabled, subprocesses started by the Bash tool inherit a W3C `TRACEPARENT` environment variable. A span is one timed unit of work in a trace, and the variable lets spans from child processes correctly parent to Claude Code's trace tree. The condition matters: the variable is passed along when tracing is enabled. Hannah therefore confirms that OTEL tracing is on and that Claude Code is at one of these versions or later, and her scripts can then find `TRACEPARENT` in their environment.